Looking up a workspace key's ID in the legacy Usage and Cost API's usage report won't find the Claude Managed Agents (beta) sessions that the key started, because `api_key_id` is `null` for that usage, as is `account_id`. Sessions started by a deployment are treated the same way. The report files them under a service account that Anthropic manages and creates for each workspace where sessions run, with an ID beginning `svac_`. Group by `service_account_id` to see it.